**Briefing: the webinar "Best Practices for Government: IT Modernization with Claude"**

*What it is.* "Best Practices for Government: IT Modernization with Claude" is an Anthropic webinar, available on demand, about using Claude, Anthropic's AI model, to update old government technology.

*The problem it starts from.* Anthropic's description of the webinar observes that government teams run services that people count on, and that those services often sit on systems that are decades old. An aging system of that kind is what the webinar calls a legacy system.

*Who speaks.* Three speakers are featured. Chris Tonjes, Chief Information Officer (CIO) of the DC Department of Employment Services, is the government technology leader among them. The other two work at Anthropic: Chesley Chan, listed as Technical Staff, Public Sector, and Michael Caracciolo, listed as Marketing, Public Sector.

*The government account.* Viewers hear directly from the government side on three matters: modernizing a legacy system with Claude, the lessons that came out of that work, and how peers can do the same thing securely.

*The learning topics.* Anthropic lists four things that viewers will learn:

- Where to start
- How to keep your team in control
- How to modernize securely
- What's new from Claude for the public sector

*The intended audience.* The webinar addresses CIOs and IT modernization leaders at U.S. public sector organizations.